**Q: Which charts can never be left out of an initiating-coverage report?**

Task 4 (Chart Generation) of the initiating-coverage skill, in Anthropic's financial-services repository, marks four charts as mandatory and specifies a chart type for each. `chart_03` shows revenue by product as a stacked area chart. `chart_04` shows revenue by geography as a stacked bar chart. `chart_28` presents the sensitivity of the discounted cash flow (DCF) valuation as a 2-way heatmap. `chart_32` is the valuation football field, which draws the valuation ranges as horizontal bars. All four are among the 25 required charts, and the skill tells Claude not to skip any of them.